**Q: oncall-kit, Mine phase gate. What has to be at the top of the post?**

A verifiable header of mechanical self-checks, not prose. Anthropic's `oncall-setup` skill requires the gate post, where Claude stops for human review at the end of Phase 1 (Mine), to open with it. The header includes:

- The count of mined incident IDs. It must equal the number of entries in `lessons.md` and contain zero holdout IDs (incidents reserved for validation) or excluded IDs. All three checks and their results are stated.
- A line reading exactly "Routing conflicts: none" or "Routing conflicts: [list]". Resolving a conflict silently is forbidden, and this line makes silence impossible.
- One sample correlation row showing its provenance tag.

The header also has a checklist of routing handles and action targets.